A multi-product UGC (user-generated-content style) segment needs the held item tied to its reference images, `@Image2` and `@Image3`, while `@Image1` anchors the person:

```
@Image1 in the same setting. The held product matches @Image2 / @Image3 exactly.
<action>. He/She says: "<script>".
No music score. No subtitles or on-screen text.
Vertical 9:16 format.
```

The base version omits the product sentence. It opens with `@Image1 in the same exact setting throughout.`, then gives a one-sentence action, the verbatim quoted speech, and the same two closing lines. Both forms are the QuickDesign skill's compact skeleton for Seedance 2.0 Reference-to-Video, published in anthropics/claude-plugins-community.